**Q: I just picked my WSL distro in Claude Code Desktop for the first time. It took a while to start, and it didn't land in my project. Did something go wrong?**

Both behaviors are expected. The first session in a given WSL 2 distribution takes a little longer because Claude is setting up inside it. A WSL session in Claude Code Desktop on Windows also begins in the distribution's home directory, so choosing the project is the next step. Open the folder picker and select your project folder. Browsing takes place within the distribution, so you'll see Linux paths such as `/home/you/project`. The first session in that folder also shows the workspace trust dialog.